**We're building a React Native app, and our Jest tests run under `jsdom`. Since it's all JavaScript, `@anthropic-ai/bedrock-sdk` should just work there, right?**

Neither of those is supported at this time. The Anthropic SDK for AWS Bedrock (`@anthropic-ai/bedrock-sdk`), the TypeScript and JavaScript library for reaching the Claude API via AWS Bedrock, does not support React Native. Jest is supported from version 28 onward, but with the `"node"` environment and not `"jsdom"`, so tests that exercise the library should run under `"node"`.

Supported alternatives for running the library include Node.js 18 LTS or later (non-EOL versions), Bun 1.0 or later, Cloudflare Workers and Vercel Edge Runtime. If you are interested in another runtime environment, open an issue on GitHub or upvote an existing one.